An admin who wants to control which Claude Artifacts tools an organization uses goes to Organization settings > Artifacts, where each one can be managed. Two tools remain off until an admin enables them, namely Claude Dashboards and Claude Motion. October 15, 2026 is the date on which three others turn on by default, with HIPAA-enabled organizations as the exception; those three are Claude Docs, Claude Slides and Claude Design.